`tool_use` blocks are the tool calls inside a Claude API response, and counting them shows whether parallel tool use is working. Keep only the responses that contain at least one such block, add up their blocks, and divide by the number of responses kept. Text-only responses stay out of the calculation. A result greater than 1.0 indicates parallel calls. For example, four tool-calling responses with ten blocks in total average 2.5.